Priya, a backend developer at a logistics firm, keeps a folder of handwritten JSON schemas that describe what her Model Context Protocol (MCP) server can do. Each time she changes a function's arguments, she has to edit the matching schema, and twice she has forgotten.

The official MCP Python SDK removes that second copy. She writes each tool as a plain Python function, marks it with a decorator, adds type hints, and describes each argument with Pydantic's `Field`. From those pieces the SDK produces the schema that Claude can understand. With version 1 of the SDK, where `mcp` is a `FastMCP` server and `docs` is a dictionary of documents, a tool looks like this:

```python
@mcp.tool(
    name="read_doc_contents",
    description="Read the contents of a document and return it as a string."
)
def read_document(
    doc_id: str = Field(description="Id of the document to read")
):
    return docs[doc_id]
```